**Q: A permission prompt in the Claude Code VS Code extension offers to remember my approval for "all projects", but I only want it for the current session. Can I change that without a mouse?**

Yes. Focus that option in the permission prompt and press the `Left` or `Right` arrow key to change where the approval is saved. This keyboard control requires Claude Code v2.1.268 or later.

Only some permission prompt options save your approval. For those that do, the option's label tells you where it will be stored, with wording such as "all projects" or "this session". After pressing an arrow key, check the label to confirm that it names the place you want before you approve.